The "M&A Diligence — Standard" schema, from the tabular-review skill in Anthropic's claude-for-legal repository, is written in YAML. A top-level `schema:` key holds a `name` and a list of `columns`. Every column carries an `id`, a `label`, a `type` and a `prompt`, the prompt being the question asked of each contract. Columns whose type is `classify` also carry an `options` list.

```yaml
schema:
  name: "M&A Diligence — Standard"
  columns:
    - id: counterparty
      label: "Counterparty"
      type: verbatim
      prompt: "Name the contracting party other than the target entity, exactly as it appears."
```